A data engineer connects to an older MCP server that has a long-running `start_job` tool. Each time she calls it from her saved connection, the call is refused before any work begins.

She is using `mcpdo`, the experimental connection client in the `@modelcontextprotocol/inspector` package. On a legacy connection, a plain `tools/call` refuses any tool that requires task support. The `--task` flag turns the request into a task-augmented call:

```bash
mcpdo @my-server tools/call --task start_job size:=large
```

The flag applies only to legacy servers. Over a modern connection, the server chooses for each request whether it returns a task, so `--task` alters nothing that goes over the wire. `mcpdo connections/list` tags every connection `[legacy]` or `[modern]`, which tells her whether the flag will have any effect.